The "Lifecycle Order" step of the Virtual Agent 5-Minute Runbook, part of the Zoom plugin in Anthropic's anthropics/knowledge-work-plugins repository, sets a four-stage sequence for the Zoom Virtual Agent SDK:

1. Load the SDK script.
2. Wait for `zoomCampaignSdk:ready` or `waitForReady()`.
3. Register event handlers.
4. Call `open()` / `show()`, and do so only after readiness.

Either readiness signal in stage 2 satisfies the wait.